Server tools carry a cost warning under fallback credit, the Claude Messages API beta for retrying refused requests on another model. Any retry that does not continue the refused response can run those tools again and bill them again. This includes a retry sent without a token, since some refusals have none. A retry that continues the response, possible when `fallback_has_prefill_claim` is `true`, does not rerun the server tools that already ran.